**Usage-based billing for the Claude Desktop Salesforce setup**

Usage-based billing is a Salesforce requirement for production orgs that are being connected to Claude Desktop. Salesforce requires it first, before a Salesforce admin prepares the org by registering Claude Desktop as an agent in the Headless Toolkit App, copying the Consumer Key and activating the **Salesforce** MCP server. The requirement applies to production orgs, and a sandbox org can be prepared without it.